**Q: What arguments does the Go tool runner constructor expect? The compiler rejects `MaxIterations` next to `Model`.**

The two fields live at different levels. `client.Beta.Messages.NewToolRunner`, the Go SDK's beta tool runner for the Claude API, takes a `[]anthropic.BetaTool` slice and an `anthropic.BetaToolRunnerParams` struct. Request fields such as `Model`, `MaxTokens` and `Messages` go inside the nested `BetaMessageNewParams`, while `MaxIterations`, which bounds the loop, sits beside it.

```go
runner := client.Beta.Messages.NewToolRunner(
	[]anthropic.BetaTool{getWeather},
	anthropic.BetaToolRunnerParams{
		BetaMessageNewParams: anthropic.BetaMessageNewParams{
			Model:     anthropic.ModelClaudeOpus5_6,
			MaxTokens: 1024,
			Messages: []anthropic.BetaMessageParam{
				anthropic.NewBetaUserMessage(anthropic.NewBetaTextBlock(
					"Is it raining in Boston?",
				)),
			},
		},
		MaxIterations: 10,
	},
)
```

Here `getWeather` is a tool you defined earlier, passed as the first argument, and the model is Claude Opus 5.6.